**`disableAutoMode` in managed settings**

`disableAutoMode` is the setting an administrator uses to keep developers out of Claude Code's auto mode, the permission mode in which a classifier model reviews actions instead of the user. Set it to `"disable"` in managed settings:

```json
{
  "permissions": {
    "disableAutoMode": "disable"
  }
}
```

Two things change. The `Shift+Tab` cycle that switches permission modes in the CLI no longer includes `auto`, and a session launched with `--permission-mode auto` begins in Manual mode, which asks before most edits, shell commands, and network access.